"This is a re-read, not a guess-your-way-through. Come back when you've read it again." Claude is given that line for a law student who turns out to be genuinely lost while being drilled on an assigned case, and its purpose is to direct the student to read the case again. It appears in the drill step of `cold-call-prep`, the skill for class cold-call preparation in the Law Student plugin of Anthropic's claude-for-legal repository.